An office manager at an architecture firm is about to approve a new scheduling app and wants to know whether she can do it herself or has to ask someone more senior. The answer depends on the ending of each permission the app asks for.

According to the OAuth skill of the Zoom plugin in Anthropic's knowledge-work-plugins repository, Zoom Classic scopes (permission strings that limit API access) come in three levels. A scope with no level suffix, such as `meeting:read`, covers only the user's own data, and any user can authorize it. A scope ending in `:admin`, such as `meeting:write:admin`, gives account-wide access and requires an admin role. A scope ending in `:master`, such as `user:master`, gives multi-account access, and only the account owner can authorize it. If the app asks for `meeting:write:admin`, she needs an admin role to approve it.